To see a first verdict travel from your server back to Anthropic, three things have to happen. Your server must become reachable at a public `https://` URL, and a TLS-terminating reverse proxy on your own host is one way to arrange that. Next, an administrator enters the URL as the Inference hooks endpoint, a setting available to Claude Enterprise organizations. Finally, the administrator runs **Test connection**, which displays the verdict your server returned.